# Design note: a shared, scheduled `/write-query` skill in Claude Cowork

**Problem.** Ad-hoc data questions arrive all day in `#analytics-requests`, and several analysts answer them. The team wants drafts ready early and numbers that agree.

**Starting point.** The Data plugin for Claude Cowork includes `/write-query`, a skill that reads the warehouse model, writes the SQL and answers the business question. A plugin skill is meant as a base that a team adapts to its own practices and expertise.

**Customization.** After finishing a data question in Cowork, the analyst either saves that work as a new skill or folds feedback into the existing one:

```
Make what we've done in this task so far into a skill, or edit the /write-query skill with my feedback.
```

This takes a few minutes of conversation, and from then on the skill runs with the team's standards.

**Scheduling.** Cowork creates a recurring task when you type `/schedule` in the prompt or open Scheduled in the sidebar. The team uses:

```
/schedule Every hour, check #analytics-requests for new questions, run /write-query on each one, and write the draft answer to Analytics/Inbox/<thread-id>.md for me to review before it goes back.
```

The task watches the channel and drafts the query and the answer, which can be waiting before anyone has read the message. It writes drafts only, and a person reviews each one before it returns to the asker.

**Sharing.** The customized skill now holds the warehouse model, the certified metrics and the answer format. Giving it to teammates means all analysts write SQL against identical definitions, so the business hears one number whoever it asks.